The **Customer use** option must be picked before accepting the terms whenever the **Enterprise Frontier Safeguards** card in the Verification Portal makes no mention of customers. It applies to companies preparing to offer Enterprise Frontier Safeguards (EFS) to their customers on Claude Platform, and the admin selects it when the portal asks. A company can't switch back from it on its own. If the portal never presents the option, the admin should stop and ask the Anthropic account team.